Cowork cloud sessions run in Anthropic-managed environments instead of on the user's machine. Their successful connector calls are counted by `connectors_used_count`, a user activity field of the Claude Enterprise Analytics API found in `cowork_metrics` and `chat_cowork_unified_metrics.sessions`. For dates before November 9, 2026, most of those calls are missing, and the earlier dates are not restated. Counts therefore rise on November 9 even with steady use, so totals on either side of it aren't comparable. The newest available day can also read low until the following day's data arrives.